An intern at a ski-resort operator was told that the company reaches Claude through Claude Models on Google Cloud (Anthropic managed). He is about to build an autonomous snow-report writer and has started on the introductory steps: Claude Console signup, then `ant auth login`. Those steps, and the getting-started examples for Claude Managed Agents (beta), are written for the Claude API. His platform has setup steps of its own, which he should follow instead, and then he should look at how requests are made on that platform and adapt the examples to match. A developer on Claude Platform on AWS does the equivalent: use the AWS platform's setup steps, check how to make requests there, and adjust the examples. Managed Agents has beta status on both of these platforms.